# Definitions, context and gaps in Claude Tag answers

A data answer is useful only when the asker and the system mean the same thing by a metric. Anthropic's Claude Tag guide for startups (November 2026) returns to this point in its customer accounts and in its starter instructions, which are messages opening with "@Claude remember for this channel:" that set how Claude works in a Slack channel.

The first remedy is a shared set of definitions. Orderful, an EDI platform, uses a semantic layer, which encodes agreed definitions and metrics. Because every answer and every build draws on it, self-serve analytics there can stretch from conversational questions to full data builds, and anyone can turn a Slack question into a dashboard merged to production. The self-serve data instruction applies the same idea by directing Claude to the team's governed models and to the definitions in a data skills repo. If a metric's definition is unclear, Claude is to ask which one is meant.

Context is the second ingredient. Jen Huhn, monetization PM at Descript, said that business intelligence has always promised self-serve for business users, and that she had never seen this realized until Descript had Claude Tag set up "with immense context for our data."

The third is a rule for what to do when information is absent. In a data channel, Claude is told to call uncovered data unvalidated instead of guessing. In a reporting channel, it is told to flag anything missing instead of filling the gap, to link its sources in threads, docs and data, and to separate verified from assumed.

Both instructions also fix an order. A data reply opens with the answer, followed by the number, its driver and any caveat. A recurring report opens with what changed and what needs a decision. It goes in its own thread for an owner to edit, nothing is sent without a person's approval, and repeated edits should prompt Claude to suggest updating the instructions.